The former name of a renamed GitHub repository is risky to send in a Claude Tag Bundle update. If a different repository has since taken that name, the entry can grant Claude access to that other repository. When your systems store a Bundle's write access list or read-only list, read the Bundle's repositories again and update the stored names from the result before you send the list. This applies to the Claude Tag API, which is in beta and available to Claude Enterprise organizations only.